**Choosing between code and a model to grade an eval**

Someone designing the grading method for an eval of a Claude application often has two options: let a language model judge each output, or test it with code. The deciding question is whether a code-based test exists for what is being measured. If it does, it should win over the model, whose convenience comes with exposure to gaming and a tendency to latch onto surface features. That code-based test is called a programmatic check.